# Effort limits when Claude's thinking is turned off

Two request settings on the Claude API interact closely. The `thinking` object decides whether the model reasons before it answers, and `output_config.effort` sets the effort level. On Claude Opus 5, Claude Sonnet 5.5 and Claude Haiku 5.5, switching thinking off puts a ceiling on effort: `high` is the top level allowed. A request that pairs thinking off with `xhigh` or `max` gets a 400 `invalid_request_error` with this message, where `{level}` is the effort that the request asked for:

```text
output_config.effort '{level}' is not supported when thinking is disabled on this model. Use effort 'high' or below, or enable thinking.
```

The three models turn thinking off with different values. Claude Opus 5 and Claude Haiku 5.5 take `{"type": "disabled"}`, while Claude Sonnet 5.5 takes `{"type": "between_tools"}`. The wording "thinking is disabled" includes both values, so a Claude Sonnet 5.5 request with `"between_tools"` meets the same `high` ceiling, even though the developer never sent the word `disabled`.

The message offers two ways out. One is to keep thinking off and drop effort to `high` or a lower level. The other is to "enable thinking", which here means adaptive thinking. A request gets adaptive thinking by omitting `thinking` altogether or by sending `{"type": "adaptive"}`. Adaptive thinking is the route for a developer who wants `xhigh` or `max` on any of these three models.